Cross-account replay is the pattern of saving a Messages API conversation under one account and resending it under a different one. On Claude Haiku 5.5 this pattern costs the conversation its stored reasoning: thinking blocks, the content blocks that hold that reasoning, are dropped when the sending account is neither the producer nor linked to it. No error marks the loss. A service that serves several customers out of one conversation store is a typical case. The remedy is to replay every conversation through the account that produced it.